"Changes saved" appeared after every request in an orchard's irrigation-schedule app, even on days when the schedule file stayed exactly the same. Growers stopped trusting the banner, and the developer needed something more accurate to show them.

The app uses the text editor tool on the Claude API (`text_editor_20250728`, named `str_replace_based_edit_tool`) with `claude-opus-5-6`, so Claude can view and edit the files. An edit is not guaranteed in such an exchange: Claude examines the files with `view` and might then modify them with a command such as `str_replace` or `insert`. In the last step, Claude provides a complete explanation of what it found and what changes it made.

The developer now displays that closing explanation from the Messages API response. Since the tool is client-side and the app executes every command, the banner appears only when the app actually performed an edit.